**One line that every copied values file needs**

Imagine a Kubernetes deployment of self-hosted Claude Managed Agents with one server values file (`cma-server-values.yaml`) and two sandbox values files (named like `cma-values.yaml`). Moving to 0.20.0 means placing copies of all three in the new archive's top directory. Editing only the server copy isn't enough, because `helm upgrade` fails without the setting and each copy must carry it. The required top-level entry is `release: 0.20.0`.